**Q: I registered the terminal's redirect URI for Workforce Identity. How can I tell it actually works in Claude Code?**

Test it with one developer once sign-in from Claude Code is turned on for your organization in the Enterprise Admin Console. The check is for in-app Workforce Identity sign-in, shown as **Vertex AI** with **Workforce Identity** on the **Connection** page.

Pick someone who has Claude Code 2.1.345 or later. Ask them to run `/login` in Claude Code and sign in at your identity provider, then run `/status`. The **Google Cloud sign-in** row shows `signed in`, which confirms the registration. A developer on an earlier version can't run this test, because those versions use the developer's own Google Cloud credentials.